**Are a deployment's starting events the same as a session's?**

*Experienced with Claude Managed Agents sessions, where `initial_events` won't take a system message. I assume scheduled deployments have the identical restriction?*

They differ on exactly that point. The `initial_events` of a deployment, the beta object that creates a session each time its cron schedule fires, also accept `system.message`. A session's `initial_events` do not accept that type. The deployment still needs a starting event, though: its list must include at least one `user.message` or `user.define_outcome`, so a `system.message` goes alongside one of those. If you later reuse a deployment's event list to create a session directly, remove the `system.message` first.